**On-call handoff: Claude alerts owned by the infrastructure team**

These three alerts reach us rather than the application developers, because each one traces to infrastructure or organization configuration.

**Alert: every call to Claude Platform on AWS fails**
Look for `"Outbound web identity federation is disabled for your account"` in the response. Run `aws iam enable-outbound-web-identity-federation`. The command is needed once for each AWS account, so having run it in the staging account does not cover the production account.

**Alert: the gateway's TLS handshake with the Claude API fails over P-384**
Enable TLS 1.3 or the P-384 curve (`secp384r1`) on the gateway's outgoing connections. The same applies to any proxy. Do not tidy the configuration by disabling existing TLS versions or curves during this change, because doing so can break connections.

**Alert: a 400 `invalid_request_error` after a model change on the Claude API**
Check for the message "In order to access this model, your organization or workspace must have data retention enabled." It means that the new model requires 30-day data retention and that our legacy zero data retention (Legacy ZDR) arrangement doesn't cover it. If the service owner wants to remain on zero data retention, present these options:

- Move the service to a model that doesn't require data retention. Claude Opus 5.5 is one.
- If the model is Claude Opus 5.6, find out whether the organization can become eligible under Legacy ZDR.
- Use Enterprise Frontier Safeguards, provided that the organization qualifies.

Record which account, gateway, or model was involved when closing the ticket.